p99 latency marks the slowest tasks in a Claude API workload. Effort, model selection and thinking off shorten the typical task and its p90, but none of them bounds p99. The levers that do are limits, retries and hedges. Which of them fits depends on why the slow tasks are slow, so identifying that cause is the first step, before any lever is chosen.